A spreadsheet-analysis assistant on Claude Opus 5.6 handles quick lookups most of the time, but occasionally a user asks for a tricky forecast. The developer raises the top-level effort setting for that one request and sees the long conversation written to cache again.

On the Claude API, changing `effort` at the top level always invalidates the messages cache, and on some models the tools and system caches too. The cache-preserving route is a system message with empty content that carries the new setting, appended to `messages[]` after the cached prefix. In Python:

```python
messages.append({"role": "system", "content": [], "output_config": {"effort": new_effort}})
```

Here `new_effort` holds the effort level the assistant wants. The top-level setting stays as it was. Requests must include the beta header `mid-conversation-output-config-2026-07-01`, and the model must be a supported one, which Claude Opus 5.6 is.